**`[github-mcp] bundled server connected` and managed-settings lines in `main.log`**

A `[github-mcp] bundled server connected` line that lists `HTTPS_PROXY` under `envKeys` shows that Claude Desktop on 3P (third-party inference) handed a proxy to the built-in GitHub connector. The line is in `main.log` in the app's logs directory. That log also covers proxy variables from Claude Code managed settings, in a line that names the variables set or replaced and the settings file they came from.